**Deciding whether to retry a failed Claude API call**

Retry logic needs to know the failure category. Network problems, statuses of 500 or more and 429 responses (apart from a spend-cap 429) are worth another attempt, whereas other 4xx responses are not. Searching the error text is the wrong way to learn the category, and one broad handler discards it. Anthropic SDKs such as Python, TypeScript and Java encode it in typed exception classes, one per status, which code catches narrowest first with a clause for each category handled differently.